# Code review: a homemade summarizer that keeps the last turns

**Context.** The application calls the Claude API with a model that has preserved thinking, and it sends Claude's thinking blocks back with the history. The Python below uses the team's own helpers.

```python
def shrink(messages):
    older, recent = split_off_recent_turns(messages)
    summary = run_our_summarizer(older)
    return [make_summary_message(summary)] + recent
```

**What works.** A summarizer of one's own needs no beta header and no API parameter, and it can leave recent turns word for word. The team maintains the summarization call, its prompt and the history rewrite, and sends the summary as its own message.

**Blocking issue.** `recent` still holds thinking blocks. With a developer-written summary, the thinking in kept turns fails the prefix check on models with preserved thinking, so those turns do not keep it. A homemade summarizer fits best when the summary replaces the entire history, and this function retains part of it.

**Suggested change.** Move to compaction on demand, the beta feature in which Claude writes the summary on the server when the application asks. It takes the `compact-2026-09-04` beta header and a top-level parameter named `compaction`. Two properties match the intent of `shrink`:

- The summary can cover only the older turns, so the last few reach Claude verbatim.
- The kept turns can retain their thinking, provided certain conditions are met.

**Before merging.** Check those conditions. They are relevant only when an application sends thinking blocks back on a model with preserved thinking and also keeps recent turns or compacts in the background. This application sends thinking back and keeps recent turns, so they apply.